# Side by side: Claude Code in VS Code and in JetBrains IDEs

Claude Code, the agentic coding tool that reads your codebase, edits files, and runs commands, integrates with two editor families. In either one it serves the same purposes: building features, fixing bugs, and automating development tasks across multiple files and tools.

## What each integration offers

The VS Code extension, `anthropic.claude-code`, puts inline diffs, @-mentions, plan review, and conversation history directly in the editor. It can be installed in Cursor too.

The JetBrains plugin runs in IntelliJ IDEA, PyCharm, WebStorm, and other JetBrains IDEs. It provides interactive diff viewing and selection context sharing.

## How each is installed

For VS Code, open the Extensions view with `Cmd+Shift+X` on Mac or `Ctrl+Shift+X` on Windows and Linux, and search for "Claude Code". After installing, open the Command Palette with `Cmd+Shift+P` or `Ctrl+Shift+P`, type "Claude Code", and select **Open in New Tab**.

For JetBrains, install the Claude Code plugin from the JetBrains Marketplace and restart the IDE. The plugin has a prerequisite: it requires the Claude Code CLI, which is installed separately.

## Which accounts work

The two editors are alike on this point. Both work with a Claude subscription, as do the terminal CLI, the desktop app, and the web. VS Code and JetBrains, together with the terminal CLI, also support an Anthropic Console account and third-party providers.